A courier company's route-notes agent is stuck on a model that has just been retired, and the person who owns the agent definition is away until tomorrow. The on-call developer controls only the code that starts conversations, and drivers need notes today.

Claude Managed Agents (beta) allows a session override, in which the request that creates a session sets the model. An override with a supported model replaces the agent's retired model for that session, so the developer can name a supported model and its settings there.

Naming the retired model doesn't work: a request that sets a retired model, either on an agent or in a session override, returns a 400 error. The override also applies only to the session being created. The agent version still holds the retired model, so the owner needs to update the agent and resend the model settings worth keeping.